**Getting HTTP 400 from the Claude API: `role 'system' is not supported on this model`. What did I do wrong?**

Your `messages` list contains a `{"role": "system", ...}` entry, known as a mid-conversation system message, and the model you called doesn't accept those. The feature is model-gated: only some models support it, and the rest answer with a 400 error carrying exactly the text `role 'system' is not supported on this model`. To keep using the entry, set `model` to one that supports mid-conversation system messages. If you were only trying to set an ordinary system prompt, move that text out of `messages` and into the top-level `system` parameter of the request.